**Support case: the workspace header disappears on tool runner calls (Claude API, PHP SDK)**

*Report.* A team's API key isn't scoped to one workspace, so their requests have to name one. They put `anthropic-workspace-id` in the client's `extraHeaders`. After they started using the SDK's tool runner and its Managed Agents methods, requests from those methods went out without the header.

*Cause.* The tool runner and the Managed Agents methods send `extraHeaders` of their own. Those replace the client's set, and the workspace header is lost along with anything else placed there.

*Fix.* Set the header in a middleware, a function that receives each outgoing request and passes it on by calling `$next`. A header added this way does reach the tool runner and the Managed Agents methods.

```php
use Anthropic\Client;
use Psr\Http\Message\RequestInterface;
use Psr\Http\Message\ResponseInterface;

$workspaceMiddleware = function (RequestInterface $request, callable $next): ResponseInterface {
    if (!$request->hasHeader('anthropic-workspace-id')) {
        $request = $request->withHeader('anthropic-workspace-id', 'wrkspc_...');
    }

    return $next($request);
};

$client = new Client(requestOptions: ['middleware' => [$workspaceMiddleware]]);
```

The `'middleware'` option takes an array, so the function is wrapped in brackets even when it is the only one. The function adds the header only when the request doesn't carry it yet, and it returns the response that `$next` produces.

*Follow-up.* The team asked whether one billing script could still target a different workspace. It can: `create()` accepts `workspaceID:` on each call, and that value wins over the middleware's header. An application that only makes a few `create()` calls can skip the middleware and pass `workspaceID:` every time.